Guests on an event may get an email from Google Calendar after Claude edits your schedule. Creating an event, modifying one, and removing one can each trigger the message. The way to prevent it is an instruction in the conversation: say to Claude that it should not notify the guests. Keep this in mind whenever you make event changes through Claude's Google Calendar connector.